**`client.beta().files()` and `client.beta().skills()` compared with their non-beta forms (Anthropic Rust SDK)**

`client.beta().files()` and `client.beta().skills()` mirror the non-beta `client.files()` and `client.skills()` in the Anthropic Rust SDK. Method names, parameter types and endpoints match between each pair. The difference lies in the return types, which carry a `Beta` prefix on the beta clients: `BetaFileMetadata` replaces `FileMetadata`, and `BetaSkill` replaces `Skill`. One exception is file `download`, which returns `ByteStream` on both clients.

```rust
// params: SkillRetrieveParams
client.skills().retrieve(params).await        // Skill
client.beta().skills().retrieve(params).await // BetaSkill
```